**Turn-scoped system message for hidden tool output (beta)**

A turn-scoped system message is a `role: "system"` entry in `messages` with `clear_at: "next_user_message"`. It is in beta and requires the header `mid-conversation-system-clear-at-2026-08-21`. One use is telling Claude Fable 5.1 that the UI hides tool output, since the model might otherwise run commands to "show" results that the user never sees. Send it after each hidden output:

```json
{
  "role": "system",
  "clear_at": "next_user_message",
  "content": "Only you see that command's output — the user's terminal shows at most a few lines of it. If the user needs to read any of it, put it in your reply."
}
```